A team budgeting for content moderation on the Claude API should treat Anthropic's published monthly figures as estimates: they were based on the batch processing prompt from the content moderation guide, and real costs might turn out differently. One way to produce still fewer output tokens is to stop requesting Claude's written reason for a flag, which means removing the `explanation` field from the response.